**Go tool runner: where's the hook for putting `cache_control` on the `tool_result` block?**

There isn't one. The tool runner (beta) in the Claude Go SDK executes your tools and wraps each handler's output in an outer `tool_result` block. It exposes no hook for modifying that block, so the outer `cache_control` is not currently settable through the runner.

Prompt caching is still available one level down. Your tool handler returns a content block that goes inside the `tool_result`, and that inner block can carry `cache_control`. For text output, set the `CacheControl` field of the `anthropic.BetaTextBlockParam` that the handler returns to `anthropic.NewBetaCacheControlEphemeralParam()`.